**Q: We have our shopping agent emit custom tags for carousels, and our frontend parses them. A colleague says this will break down as we add components. Is she right?**

She is, according to Anthropic's September 2026 guide to commerce agents. Most commerce responses are UI components rather than prose, and the guide says client-parsed custom tags stop working as the surface grows, for three reasons.

First, the model is less well trained on your markup than on tool calls, so reliability drops as nested components are added; prompting alone does not guarantee well-formed data. Second, tag definitions live in the system prompt, so each new component bloats context and each edit risks regressions elsewhere. Third, past conversations get stored in a format only your parser can read.